**Q: Idle sessions' `/workspace` directories hang around for about a week on our Compose box. Bug? We run self-hosted Claude Managed Agents, upgraded from 0.16.0.**

That's expected. On Docker Compose, each session's `/workspace` usually stays for 7 idle days, and deployments upgrading from 0.16.0 or earlier need to leave disk space for these workspaces.

To keep them for less time, set `CMA_SANDBOX_WORKSPACE_KEEP` in your `.env` file:

```
CMA_SANDBOX_WORKSPACE_KEEP=3d
```

`3d` is an example value that shortens the usual 7 days. Choose a period that fits both your disk and how long your sessions sit idle before someone returns to them.